On an internal training portal, staff move in and out of the video screen all day. The React developer responsible for it wants the calling library set up once when the screen appears and torn down when it goes away.

The Zoom plugin's React example for the Zoom Video SDK, in the anthropics/knowledge-work-plugins repository, handles this in a mount-only `useEffect`, meaning one with an empty dependency array. The effect creates and initializes the client, stores it in state, and calls `ZoomVideo.destroyClient()` in its cleanup function:

```typescript
useEffect(() => {
  const init = async () => {
    const zmClient = ZoomVideo.createClient();
    await zmClient.init('en-US', 'Global', { patchJsMedia: true });
    setClient(zmClient);
  };
  init();

  return () => {
    ZoomVideo.destroyClient();
  };
}, []);
```

Because `setClient` runs after the awaited `init`, the client only reaches state once it is initialized.